**Is there a Claude plugin that can help me figure out why my YouTube numbers move the way they do?**

Yes. The Claude marketplace lists a plugin called YouTube Analytics - Automations.app. According to its listing, it analyzes YouTube Studio, which is YouTube's dashboard for creators, along with authorized channel reports. The stated goal is to find what is driving four things: reach, watch time, retention and subscribers. If your question is why more people saw a channel's videos, why they watched for longer, why they stayed through a video, or why the subscriber count changed, those are the measures that the YouTube Analytics - Automations.app plugin says it examines.